**Q: First time trying the Linear × Claude Managed Agents quickstart from anthropics/claude-quickstarts on my laptop. What do I do before anything else?**

Give the bridge a public address. The bridge is the small server that passes Linear @mentions to a Claude Managed Agent and posts the replies back, and both Linear and Anthropic call it through webhooks. Create the env file first, then open a tunnel:

```bash
cp .env.example .env
ngrok http 3000
```

`cloudflared tunnel` works as an alternative to ngrok. Note the public URL that the tunnel gives you and set it as `BASE_URL` in `.env`. Every later step of the local setup uses that URL, including the Linear OAuth callback, the Linear webhook, the Anthropic webhook and the install page.